Each Claude API request has to name a workspace when its Developer API key was created with organization-wide scope. Consider a batch script that works across three workspaces with one key, for which **Organization** was selected under **Scope** in the Claude Console. No call from that script may leave the workspace unnamed, and the place to put it is the `anthropic-workspace-id` request header.